A platform engineer inherits an organization full of accounts used by automation, and nobody remembers when they were added, changed or retired.

The Claude API's compliance activity feed (`GET /v1/compliance/activities`) keeps a history of these service accounts through three activity types:

- `platform_service_account_created` records that a service account was created.
- `platform_service_account_updated` records that one was updated.
- `platform_service_account_archived` records that one was archived.

Every one of them carries `service_account_id`, the account's tagged ID, which looks like "svac_...". The engineer can select the three types with the `activity_types[]` query parameter and group the results by `service_account_id` to rebuild each account's timeline. A page can hold fewer than `limit` activities while `has_more` is `true`, so he should continue until `has_more` is `false`.